The documentation site's repository at Hana's company is going through a month of bulk renames, and she wants Claude's reviews paused there without dropping the repository from her setup. Claude's Code Review has a per-repository switch for this. An Owner or Claude Ship admin goes to **Organization settings > Claude Ship** on claude.ai, clicks **Edit** on the repository's row, and turns off **Code review**. The repository remains in the list, and the **Repositories** table shows it as Off. If that repository has a Claude Approvals policy, the policy can still start billed reviews while the switch is off. Hana stops those by changing the policy or turning off Approvals. Code Review's spend limit applies to such reviews.